Some conversations need a different amount of effort on one turn than on the turns before it, and the developer wants the prompt cache to survive the switch. On Claude Opus 5.5 and Claude Fable 5.1 this is possible, and it is also possible on Claude Opus 5, Claude Haiku 5.5 and Claude Sonnet 5.6 where the platform supports it. The mechanism is per-message effort: an `output_config` applied per message, which changes the level mid-conversation and keeps the cache intact.